# How to map a buying committee with the Common Room account-research skill

The account-research skill in the Common Room plugin handles questions such as "Who are we missing at acme.io?" with a five-step buying-committee workflow. These are the steps it gives Claude.

1. **List the known contacts.** Call `commonroom_list_objects` for contacts filtered by the organization, and collect each person's title, Spark persona, scores and recent activity. Spark is one of the sources of research in Common Room's data.
2. **Map each contact to a role.** There are five: Champion, Economic Buyer, Technical Evaluator, End User and Gatekeeper. When a Spark persona is present, it decides the role. When it is absent, infer the role from title and activity, and say that it is inferred.
3. **Name the gaps.** Compare the mapped contacts with the roles the deal needs. Those roles come from the company context, meaning what the user's company sells and who it sells to, or from asking the user. A champion who has left the company gets flagged here.
4. **Find candidates.** For each gap, look among Prospector contacts at the account's domain (Prospector is where the skill looks for people not in the workspace) and filter by title and seniority. Show two or three people per gap, each with a title and the reason they fit.
5. **Save the chosen ones.** Wait until the user approves the names, then call `commonroom_create_object` with `prospectorContactId`. Add the saved contacts to a segment only if the user asked for that. Finish by offering outreach through compose-outreach.